**Reaching Microsoft Foundry through a gateway**

When the team behind your organization's LLM gateway (its proxy to the model provider) specifically names Microsoft Foundry, Claude Code needs the gateway address, the gateway's credential, and a switch that selects Foundry. The address goes in `ANTHROPIC_FOUNDRY_BASE_URL` and the switch is `CLAUDE_CODE_USE_FOUNDRY`. The credential travels to the gateway in the `x-api-key` header, and the variable that supplies it is `ANTHROPIC_FOUNDRY_API_KEY`. PowerShell users set all three like this:

```powershell
$env:ANTHROPIC_FOUNDRY_BASE_URL = "https://llm-gateway.example.com/foundry"
$env:ANTHROPIC_FOUNDRY_API_KEY = "sk-gateway-key"
$env:CLAUDE_CODE_USE_FOUNDRY = "1"
```